`desktopHome` is a Claude Desktop admin setting that controls unified Claude, the single message box combining chat and Claude Cowork. In current versions of Claude Desktop used through Amazon Bedrock, Google Cloud, or Microsoft Foundry, an unset `desktopHome` now reads as `standard`, and `standard` turns unified Claude on. As a result, an organization whose configuration had chat on and Cowork off finds that its users now get Cowork too.